**SMART v1 and SMART v2 scopes compared**

Two scope syntaxes are in use for SMART on FHIR, the OAuth 2.0-based authorization framework for FHIR APIs. The smart-auth.md reference in the fhir-developer skill of Anthropic's experimental Claude for Healthcare plugin calls v2 the current standard and v1 legacy but still widely used.

Both begin with a context and a resource, and they differ in the ending. Version 1 takes the form `<context>/<resource>.<read|write|*>`. Version 2 takes the form `<context>/<resource>.<permissions>`, where the context is `patient`, `user` or `system`, the resource is a type like Observation or the wildcard `*`, and permissions are spelled with c (create), r (read), u (update), d (delete) and s (search).

| v1 scope | Equivalent v2 scope |
|---|---|
| `patient/Patient.read` | `patient/Patient.rs` |
| `patient/Patient.write` | `patient/Patient.cud` |
| `patient/Patient.*` | `patient/Patient.cruds` |

Reading v2 strings is a matter of expanding the parts. `patient/Observation.rs` allows reading and searching Observations for the current patient, and `patient/*.rs` extends that to all resources for that patient. `user/Encounter.cruds` gives full CRUD plus search on Encounters the user can access. With `system/*.rs`, a backend service may read and search all resources.

The reference's Python/FastAPI enforcement example handles both syntaxes in one parser and collects permission letters per resource:

```python
match = re.match(r'(patient|user|system)/(\w+|\*)\.([cruds]+|read|write|\*)', scope)
if match:
    context, resource, perms = match.groups()
    if perms == 'read': perms = 'rs'
    elif perms == 'write': perms = 'cud'
    elif perms == '*': perms = 'cruds'
```

A companion function, `check_scope`, unions the letters for the requested resource type with those under `*`. It raises HTTP 403 "Insufficient scope" when the required letter is absent.